**Q: We run the MCP tunnel on Docker Compose, not Kubernetes, so NetworkPolicy isn't an option. How do we restrict where the containers can connect?**

On Docker Compose, use host firewall rules. NetworkPolicy is the equivalent tool for Kubernetes deployments. Either way the goal for MCP tunnels on Claude Platform (research preview) is identical: the two tunnel stack components, the proxy and cloudflared, should be able to reach the destinations listed in the MCP tunnel network requirements and nothing else.

A related limit applies one layer further in. Each MCP server behind the tunnel should expose just the tools and data its purpose calls for. A server built for one job shouldn't also offer unrelated tools or data through the tunnel.